Ingrid, a developer at a trade publication, has years of articles in plain prose. Reporters ask questions such as "which suppliers are linked to companies that this investor backed?" Her spreadsheet of names cannot follow chains like that, and it lists the same firm under three spellings.

She needs a knowledge graph, a network of entities and the relations between them. The Claude Cookbook recipe "Knowledge graph construction with Claude", from March 2026, builds knowledge graphs from unstructured text. It uses Claude for four tasks: entity extraction, relation mining, deduplication, and multi-hop graph querying. Deduplication speaks to the repeated company names, and multi-hop querying, which follows several links in sequence, speaks to the reporters' chained questions. The recipe is at platform.claude.com/cookbook under RAG & Retrieval and Tools.